**Browser use vs. computer use: how do I pick?**

Look at where the task takes place. The browser use tool on Claude Platform (`browser_toolset_20260801`) fits a task that stays inside webpages and involves acting on them. It also fits pages that build their content with JavaScript.

The computer use tool fits a task that needs a whole desktop. It works through screenshots and coordinates alone. Browser use has screenshots and viewport coordinates too, and adds the page's structure: the accessibility tree, elements, forms, and tabs.

As an example, typing a query into a site's search box and following a result link is a browser use job. Operating a desktop application is a computer use job.